**If someone adds a workspace to our Google Cloud project, can my worker reach it?**

*Experienced with IAM, new to Managed Agents (beta). Our self-hosted worker on Claude Models on Google Cloud (Anthropic managed) serves one workspace. Another team wants its own workspace in the same project.*

Yes, it can. The worker's IAM role applies to every workspace in the Google Cloud project, so its reach is the whole project and not only the workspace it was built for. Creating separate workspaces in that project places no limit on what the worker can reach.

Where the workloads are untrusted, keep them apart by giving each one a separate project. Also run tool calls where they can't get to the worker's cloud credentials or the cloud metadata server.